The administrator of a medical group has been told by its compliance officer that staff can't adopt Claude until HIPAA is addressed and the related agreement with Anthropic is accepted. She expects that this will require negotiating with a salesperson.

HIPAA-readiness is part of the Claude Enterprise plan. An eligible organization can turn on a HIPAA-ready configuration and accept a BAA (Business Associate Agreement) from its organization settings. The condition matters: the option applies to eligible organizations, so she should confirm that her group qualifies before planning around it.

She doesn't have to pick the sales route for this reason alone. HIPAA-readiness and the BAA are available on both self-serve Enterprise, bought online, and sales-assisted Enterprise, arranged with Anthropic's Sales team.